Liquid LSP is a plugin made by Shopify and listed in the Claude plugin marketplace on claude.com. It provides LSP integration for Shopify Liquid templates, where LSP stands for Language Server Protocol. According to its listing, the integration works via the Shopify CLI theme language server, and the files it covers are templates written in Liquid.